# Git worktrees under Claude Code's read and write blocks

Claude Code has two settings that confine Claude to the working directories, and they treat git worktrees quite differently.

## Read block

`permissions.blockReadsOutsideWorkingDirectories` (v2.1.257 or later) also covers sandboxed commands when sandboxing is on. A linked git worktree depends on the repository's common `.git` directory, and Claude Code accounts for that. Whenever the session's working directory is a linked worktree, sandboxed commands retain read and write access to the common `.git` directory, which lets git keep working. It makes no difference whether you started there or Claude Code entered the worktree partway through the session.

## Write block

`permissions.blockWritesOutsideWorkingDirectories` (v2.1.314 or later) makes `Write`, `Edit`, and `NotebookEdit` refuse paths outside the working directories, apart from some of Claude Code's own files. It has two consequences for worktree users.

The first concerns tools. As soon as the key is on, Claude Code either removes `EnterWorktree` and `ExitWorktree` or refuses calls to them.

The second concerns subagents. A subagent configured with `isolation: worktree` has its file edits refused if its worktree lies outside the working directories. The remedy is to add a working directory. Because `/add-dir` accepts only a directory that already exists, point it at the `.claude/worktrees` directory at the repository root.

Take care over where a directory is added. The write block refuses any directory that `additionalDirectories` lists only in repository settings, meaning `.claude/settings.json`, or `.claude/settings.local.json` unless git reports that file as untracked. It likewise refuses auto memory writes to a directory that `autoMemoryDirectory` names in repository settings, until that directory is added as a working directory.